Score screens at bowling alleys are photographed, shrunk to a size Claude leaves alone, and sent off to have each frame box located. Next month a partner chain joins with its own cameras, and the team may also change models.

Either change can bring server-side resizing back unnoticed. A new image source may deliver different sizes, and a model on another resolution tier (standard or high-resolution) has different image limits. Claude's coordinates refer to the image it processed, so they would drift with no failure to alert anyone.

Mark the image block in the Messages request so that the drift becomes visible:

```json
{
  "type": "image",
  "source": { "type": "base64", "media_type": "image/png", "data": "..." },
  "transformations": { "oversized_image": "error" }
}
```

A marked image that would be resized now produces a 400 `invalid_request_error` naming its dimensions and the largest dimensions that fit.